A chaining workflow with Claude can optionally include non-LLM processing between its tasks, meaning work done without a large language model. Chaining splits a large task into sequential subtasks, and not every one of those steps has to be a Claude request. In a six-step chain that creates and posts a social media video, for example, only three steps use Claude: selecting the topic, researching it and writing the script.